# Four wrong assumptions about Enterprise Frontier Safeguards errors

Each belief below is one that an engineer could form while building a platform that offers Enterprise Frontier Safeguards (EFS) to its customers on Claude Platform.

**"No `storage_not_approved` error means the customer's user profile is approved."** Some requests from unapproved user profiles might pass without a refusal, so the 400 approval errors are no way to find those profiles. Requests that pass are still subject to EFS, and their safety data sits in the workspace's bucket.

**"A 404 on reading a message will clear on the next attempt."** In two situations it won't. An access token can't read a message in the organization that carries your customers' traffic. And a message from a workspace that is linked to a user profile, or was linked in the past, can't be read with any key or access token.

**"If bucket registration fails with the user profile ID, leave the ID out."** The error `grant_required` can appear when you register a customer's bucket with that customer's user profile ID. Your next step is to contact your Anthropic account team. Sending the registration again without the ID is not an allowed workaround.

**"A 403 or 404 on webhook registration goes straight to Anthropic."** There is a check to make first. Compare the failure with the organization webhook errors that Anthropic documents, and ask your account team if none of them accounts for it.